**Q: An old blog post's Terraform snippet uses an Anthropic provider under somebody else's namespace. It's only a plugin, so what's the harm in trying it?**

A Terraform provider runs with the credentials of the person using it. Trying an unofficial one means running someone else's code with your credentials, and for that reason a look-alike shouldn't be accepted, even for a quick test.

Anthropic's official provider, currently in beta, has exactly one source address:

```hcl
source = "anthropics/anthropic"
```

Read the address character by character. The namespace is `anthropics`, with an "s", and the provider name is `anthropic`. Anything else is unofficial, so replace the snippet's address, and take resource arguments from the official provider's pages on the Terraform Registry.